Diego's inbox agent wakes up whenever new mail arrives, and he pastes the incoming data straight into the model's prompt. One morning a message turns up whose subject line reads like an order addressed to the agent.

That message shows why MCP Events, the Beta extension to the Model Context Protocol for reacting to upstream activity, treats payloads as untrusted data. A payload is the data delivered with an event. It originates in an external system, here a stranger's email, and can carry prompt injection, which is text written to be taken by a model as instructions.

Diego's client should handle event payloads the way it handles tool results. Before a payload reaches a model, the client sanitizes or sandboxes it. The step belongs in the client's delivery path, next to deduplication by `eventId`, so that no event skips it.